Curious about what lingers after each call, the solo developer of a houseplant care app lists what a request contains: the user's plant description, Claude's JSON care plan, the schema for that plan, and a reminder function marked `strict: true`.

The app uses structured outputs on the Claude API (`/v1/messages`), which have qualified eligibility for zero data retention (ZDR), with restrictions on Covered Models. The description and care plan are the prompt and response. They aren't retained beyond the API response, unless a model's own data retention requirements apply or retention is needed to comply with law or combat misuse.

The JSON schema is the exception. It is cached for optimization for up to 24 hours since last use, so the period counts from the latest request that used it. Strict tool use runs through the same grammar pipeline, which puts the reminder function's schema under the same terms.